A platform engineer at a logistics company wants her nightly route-planning job to have an identity of its own in the company's Anthropic organization, instead of borrowing a teammate's. The Claude API's beta organization endpoints include Create Service Account for this purpose. A `POST` to `/v1/organizations/service_accounts` creates a service account, a named non-human identity, inside the caller's organization. She authenticates with an OAuth access token that has the `org:admin` scope, because Admin API keys are not accepted here.

```bash
curl https://api.anthropic.com/v1/organizations/service_accounts \
    -H 'Content-Type: application/json' \
    -H 'anthropic-version: 2026-10-21' \
    -H "Authorization: Bearer $TOKEN" \
    -d '{"name": "route-planner-nightly"}'
```

`$TOKEN` holds that OAuth token. A successful call returns a `BetaServiceAccount` object describing the new identity.